**An executor built for a single call**

Your browser automation may be able to run just one action before it has to report back, yet the browser use tool (`browser_toolset_20260801`) on the Claude API can return several calls in one turn. Limiting Claude to at most one call per turn removes the mismatch, although a sequence like click, type and Enter then spreads over more round trips. To apply the limit, set `disable_parallel_tool_use` to `true` in the request's `tool_choice`.